Declining to spend API money on a measurement run does not end a Claude API cost audit. The code shows how the project calls Claude, and the developer may be able to read a bill amount from the Console. Together these support an approximate cost per task, which must be marked plainly as an estimate. The `/claude-api cost-optimize` workflow carries on from Step 0 with this figure serving as its estimated baseline.